**R4 failure modes in the `k12-lesson-differentiation` social studies reference**

Rule R4 of the social studies reference in Anthropic's `k12-lesson-differentiation` skill names five failure modes to avoid in work for below-level students:

- Single-cause simplification, which reduces complex historical causation to one factor and undermines the disciplinary thinking the standard requires.
- Answer-embedded questions, which reveal the historical interpretation in their own wording.
- Fill-in-the-blank narratives, where students only insert pre-given facts.
- Presentism framing, which uses modern values without scaffolding historical context.
- Multiple-choice sourcing, when the standard requires open analysis or argument.